Key rotation for agent identity in self-hosted Claude Managed Agents follows one of two sets of rules.

- **Planned change:** Publish the new key. Your servers start signing with it only when every receiver (MCP server or gateway) has it. The old key stays published, through `published_key_files`, until its tokens expire.
- **Leak:** Immediately publish a key set containing only a new key, clear your web host's cache, and restart every server with the new key. The leaked key must not appear in `published_key_files`.